**Q: I already have URLs for some reports (a few are PDFs). Will Claude's web search tool read them, and won't whole pages flood the context?**

For known URLs, use the web fetch tool. It is a server tool on Claude Platform that gets the full content of web pages and PDF documents at given URLs. The web search tool, also a server tool, is for searching the web for current information.

Dynamic filtering addresses the flooding. Claude writes and runs code that filters fetched content before it reaches the context window, and web search has the same capability for search results.

To control which sites either tool can reach, set web domain restrictions, which are lists of allowed or blocked domains.